Damiano Bolzoni, co-founder and CTO of the cybersecurity startup Kai, described in a claude.com case study how his company deploys large language models (LLMs): "We implemented Claude, and LLMs in general, as a fully autonomous system rather than as a chatbot. That allowed us to use LLMs in sensitive and complex workflows while keeping control, auditability, and reliability."